**Recognizing a user profile ID**

An identifier that starts with `uprof_`, for example `uprof_011CZkZCu8hGbp5mYRQgUmz9`, is the ID of a Claude API user profile, a record of an entity that a platform serves through the API. To look that profile up with the beta Get User Profile endpoint, you place the string at the end of the path `/v1/user_profiles/`. The endpoint calls this value `user_profile_id`, and it takes no other path parameter.